**One rules-lookup library, three runtimes, one proxy**

A board-game publisher maintains a rules-lookup library that calls Claude. Its website uses the library on Node.js, a build script on Bun and a chat bot on Deno. The office network sends outbound traffic through one relay server, and the maintainer hoped a single setting would cover all three.

In the Anthropic TypeScript SDK, the place is shared but the key is not. Proxy settings always go inside the `fetchOptions` object, and each runtime expects its own option there:

| Runtime | Key in `fetchOptions` | Value |
|---|---|---|
| Node.js | `dispatcher` | a `ProxyAgent` from `undici` 7 |
| Bun | `proxy` | the proxy URL as a string |
| Deno | `client` | an HTTP client from `Deno.createHttpClient` |

The library can therefore accept a `fetchOptions` object from its caller and hand it to `new Anthropic({ fetchOptions })`, leaving each app to fill in the key for its runtime.